Some applications depend on varying effort from message to message, for example low effort for routine turns and high effort for a hard one. If such an application also turns thinking off, the Claude API can return a 400 `invalid_request_error` saying that "effort cannot change when thinking is disabled on this model". Dropping the effort changes would clear the error but defeat the design. The better trade is to give up the off setting: delete `thinking` from the request, or set it to `{"type": "adaptive"}`. Both choices select adaptive thinking.